Summarizing a conversation can orphan server state: if the part thrown away contained the ID that an MCP tool returned, the model no longer has a name for that state. Keeping such strings through context compaction is the chief duty that SEP-2567, the Model Context Protocol proposal created 2026-03-11, assigns to clients with respect to state handles. A handle is otherwise plain text in a tool result, and a client that carries tool-call results across compaction boundaries meets the duty already.